Players of an interactive horror game watch narration appear on screen as it is written by `claude-fable-5-2`. On turns where another model took over mid-paragraph, the developer sees a larger input count for the second model than she expected and suspects a metering bug.

This is how server-side fallback counts a streamed handoff. The feature, in beta on the Claude API under the header `server-side-fallback-2026-07-01`, retries a refused request on another model. In a stream, text that the first model already wrote is counted in two places: as that model's output tokens, and again as the fallback model's input tokens.

Both counts are visible in `usage.iterations`, in `output_tokens` on the declined entry and within `input_tokens` on the fallback entry. Both are billable, because an attempt that declined partway through its output is billed and so is the attempt that answered. Each is priced at its own model's rates.